**Q: I still think of the Claude family as just Opus, Sonnet and Haiku, with Opus the most expensive. Does that describe today's lineup?**

Not anymore. Next to Claude Sonnet 5.6, the current lineup has three models, and Claude Fable 5.2 carries the highest price of the group. Prices are input / output per million tokens:

- **Claude Fable 5.2:** $8 / $40, always-on adaptive thinking, June 2026 knowledge cutoff
- **Claude Opus 5.6:** $4 / $20, always-on adaptive thinking, October 2026 knowledge cutoff
- **Claude Haiku 5.5:** from $0.10 / $0.50, adaptive thinking, June 2026 knowledge cutoff

Adaptive thinking lets the model decide how much to think, steered by the effort parameter. All of these models have a 1M-token context window and a 128K-token max output on the synchronous Messages API.